A Dockerfile that already sets `AWS_REGION` means the Bedrock client code it runs needs no region edit when going from 0.x to 1.x of the `anthropic` Python SDK; the same holds for an env file, a deployment manifest or AWS profile config that provides one. With no such setting, a region must be added. Writing in `"us-east-1"` is justified only after confirming that this former implicit default was actually being used. The value goes into `AWS_REGION` or the `aws_region=` argument of `AnthropicBedrock()` / `AsyncAnthropicBedrock()`.